Two sets of rules carry over when Claude is used inside a Slack workspace. From the user's Claude account come its security standards and privacy settings, which stay the same. From the organization come its retention policies and security settings, which Slack conversations follow. Anthropic stated both points on October 1, 2025, when it described the security and controls of Claude in Slack.